**I run Claude Code with `-p` from a script. If auto mode stops over missing safety verdicts, where does that show up? I only know what the interactive version looks like.**

The kind of session decides where it lands. After repeated responses without a server safety verdict, Claude Code's auto mode can stop with a message that begins `Auto mode is unavailable — the server returned no safety verdict`.

For a non-interactive `-p` run like yours, the run ends and reports an execution error. With the default text output, the message is printed on stderr, so have your script capture that stream if you want to see it.

An interactive session handles it differently: the message shows up in the transcript as a warning, and the turn ends.